Staff at an architecture firm press Connect on a project-files MCP server in Claude Desktop on 3P, a browser opens, and Microsoft Entra turns them away. Their admin, Kenji, finds that a Conditional Access policy in the tenant demands a managed device.

The setting that addresses this is `oauth.authFlow` in the server's `managedMcpServers` entry, available with **Bring your own client** OAuth. It chooses how Entra sign-in runs for that one server and takes two values: `browser`, the system browser and the default, or `broker`, the operating system's identity broker. `broker` can satisfy Conditional Access policies that require a compliant or managed device, or token protection.

Kenji sets `"authFlow": "broker"`. That value has prerequisites: `tenantId`, `clientId` and `scope`, Entra-registered devices, Company Portal on macOS, broker redirect URIs in the app registration, and a commercial or GCC tenant.